# Decision Guide: Does the Note Support the Code?

Many rules in the procedure-coding skill, part of Anthropic's `anthropics/healthcare` GitHub repository, make a code depend on what the documentation shows. The questions below follow the skill's instructions to Claude for CPT and HCPCS Level II coding.

**Is there more than one evaluation and management (E/M) service?** The default is one E/M code for the encounter, whether office, emergency, observation, inpatient or consultation. Another requires a documented, separately identifiable service. An office visit for ongoing management of a single serious or complex chronic condition may also carry the complexity add-on.

**Where does the procedure appear?** An incision, injection, scope, repair or manipulation is abstracted from the procedure note. The plan is not the place to take it from.

**Was the patient in observation status?** If the note shows placement in or continued observation, code the per-hour observation service. Then ask whether an emergency department visit came first; if none did, the direct-referral code is added.

**Is the item named specifically?** A dispensed supply such as a dressing, tray, sterile saline or ostomy supply takes an A-code when the note or supply record names it. A high-throughput infectious-disease test takes a U-code when the order or result names the assay platform. A documented swab or draw by facility staff is coded if it is billed apart from the lab test.

**Was the preventive service done at this visit?** Medicare G0-codes, for services such as the annual wellness visit, advance-care-planning, depression or alcohol screening and diabetes prevention, need documentation that the service was performed at this visit. A mention in the history is insufficient.